**Overall accuracy on our Claude ticket router is high. Does fairness still need a separate check?**

Yes. Bias mitigation is a criterion in its own right for Claude-based ticket routing, and it measures how fair the routing is across different customer demographics. An overall figure blends every group together, so break routing accuracy out by customer group and compare the results.

The goal is consistency: accuracy should stay within 2–3 percent across all customer groups. Treat this as a recurring audit in which routing decisions are regularly reviewed for potential biases, not as a check done only at launch.